A portion of an existing Anthropic commitment can go toward buying certain software, provided the organization is eligible. One product whose listing offers this is Serval, the AI-native service management platform for IT and enterprise service teams, which is sold through Claude Marketplace. Under "How to buy Serval," the listing states the eligibility condition and invites organizations to get in touch about the right purchasing path.